**Claude Desktop has an update waiting and I'm about to kick off a long job on my build server. Update now or later?**

Update now, before the job starts. In an SSH session, Claude Code runs on the remote machine, and the task can keep going when you close your laptop, go offline, or quit Claude Desktop. Updating is riskier than that: Desktop can't always reconnect to a task that was running at the time it updated. If the update happens in the middle of a long task, you may not be able to get back into it. Install the update first, then start the session and send your task.